**Comparing a rival with the subject drug in asset-comps**

To show how a competing drug stands against the one under analysis, called the subject asset, the asset-comps skill from the anthropics/life-sciences repository collects fields such as these:

```json
"timeline": "[stated milestones, and whether it is ahead of, level with or behind the subject asset in development]",
"limitations": "[practical barriers, patient populations not served]",
"positioning": "[line of therapy, typical patient]",
"commercial": "[if marketed: publicly reported sales or market share]",
"differentiation_vs_subject": "[how it compares to subject asset]"
```

Together with regional stage, detailed mechanism, dosing and route, efficacy and safety, they make up a competitor record in `findings.json`.